`/code-review ultra` with no base branch argument makes Claude Code compare your branch against the repository's default branch. When the two share no commit and the ultrareview is refused, the `Could not find merge-base` error suggests naming the base yourself. For a repository whose default branch is `main`, the message reads:

```text
Could not find merge-base with main. Pass the base branch explicitly (e.g. `/code-review ultra develop`) or make sure you're in a git repo with a main branch.
```